# How to sort an existing tool list before adopting programmatic tool calling

An agent on the Claude API often has a mixed set of tools. Programmatic tool calling, in which Claude calls tools from code inside the code execution container, requires tool version `code_execution_20260120` or later, and a tool's `allowed_callers` field says who may call it. Sort the list in four passes.

**1. Set aside the ineligible tools.** Tools supplied by an MCP connector cannot be called from code. The computer use toolset (`computer_toolset_20260801`) and the browser use toolset (`browser_toolset_20260801`) are excluded too, since `"direct"` is the only value their `allowed_callers` field accepts.

**2. Mark the promising tools.** Look for three usage patterns:

- The tool runs across many items at once, for example 50 endpoint checks or 20 record lookups.
- Its results are large and can be filtered, aggregated or summarized before Claude sees them.
- It serves agentic search or retrieval, where repeated querying and result filtering make up most of the work.

**3. Mark the doubtful tools.** Direct calling is likely the better choice in these cases:

- Claude has to reason over each result before making the next call. A script cannot remove that model round trip.
- The user must give immediate feedback between calls.
- There are only a few calls with small responses. Container and script overhead can then outweigh the savings, particularly on the first turn of a conversation.

**4. Measure whatever remains unclear.** The feature carries a small fixed cost for container startup and script generation, and in exchange it can save a large amount in tool-result tokens and model round trips. The balance depends on the shape of the workload. Run a representative sample of your traffic with `allowed_callers` set and again without it, compare billed input tokens, and enable the feature broadly only after that comparison.